"AI Fluency: Framework & Foundations" on Claude Academy is structured to cover two kinds of material. The first is each of the AI Fluency core competencies, known as the 4Ds: Delegation, Description, Discernment, and Diligence. The second is a set of key technical and practical concepts. The course therefore includes technical content even though its focus is human-AI collaboration.